Claude Sonnet 5.6 offers the best combination of speed and intelligence in the current Claude lineup. Claude Haiku 5.5 has a different role: it is meant for high-volume tasks that are sensitive to latency. Classification, extraction and routing are typical examples of the work Claude Haiku 5.5 is intended for. Their Claude API model IDs are `claude-sonnet-5-6` and `claude-haiku-5-5`.